A substitute covering a fifth-grade class has to follow a plan while standing in front of students. He needs his own steps at a glance and the exact prompt the students are reading.

Teacher pages made by the `k12-lesson-plan-creation` skill in Anthropic's anthropics/k12-teacher-skills repository give him both. In `lesson.json`, shared content can be faceted into `teacher`, `student` and `stimulus` parts. On a teacher page, any `stimulus` blocks render first, then the teacher facet as plain script, then the student facet as one "Students see" line. When the teacher facet is written as a list of strings, it renders one move per line, the glanceable form for any script with more than two moves. Since the student text prints right beside it, the script points to that text, as in "read the story in the box aloud", rather than quoting it again.